A backend developer builds a lookup where a customer types a value and the service queries Snowflake over HTTP. She wants to pass that value separately from the SQL text and tries writing `:1` in the statement, as she has elsewhere.

The Snowflake SQL API v2 reference in the snowflake-api skill of Anthropic's claude-tag-plugins repository says named and `:1`-style numeric placeholders are not supported in the SQL API. The placeholder is `?`. Values go in the request's `bindings` field, a 1-indexed object with string keys: `"1"` fills the first `?`, `"2"` the second, and so on in order. Every value is a string, and `type` tells Snowflake how to coerce it.

```json
{
  "statement": "SELECT * FROM my_table WHERE COL_A = ?",
  "bindings": { "1": {"type": "TEXT", "value": "abc"} }
}
```

One limit applies: bindings are not supported in multi-statement requests.